"We signed something about retention already," says the CTO of an HVAC troubleshooting assistant, crossing the legal step off the list. The company now wants to extend no-retention handling to the contractors who buy its product.

An earlier signature doesn't settle it. A company that accepted zero data retention (ZDR) terms before should ask its Anthropic account team whether it needs to accept new ones. It then looks under **Platform Zero Data Retention terms** in the Verification Portal for terms that cover its end customers' traffic, in this case the contractors' requests.

If the assistant calls Claude through Amazon Bedrock, there is a specific rule to compare against: a company that already accepted the version of the terms that the Verification Portal shows doesn't need to accept them again. The match has to be with that displayed version.